The nutrition labels are done, says the agent's final message. A developer on a recipe app now wants her backend to fetch them over HTTP straight from the folder where the agent saved them, and she has budgeted a day to find the call.

In self-hosted Claude Managed Agents, that folder is the sandbox's working directory, which is `/workspace` on Kubernetes and Docker Compose. No API serves it. The first question is therefore what runs her sandboxes.

On Kubernetes or Docker Compose, she attaches Git repositories for input and has the agent upload files or run `git push`; the Files API can also attach files and download outputs. With a worker she starts, she writes to and reads from the working directory herself. With a container she starts per session, she mounts a staged directory and collects files after it exits.